The parameters `temperature`, `top_p` and `top_k` cannot be set in requests to Claude Sonnet 5 (`claude-sonnet-5`). Setting any one of the three causes the request to return a 400 error. A developer building requests for Claude Sonnet 5 should leave all three fields out, including in shared code that fills them in for every model it calls.